A puzzle publisher's agent on Claude Opus 5.6 builds a crossword over many tool calls. The developer sized its token allowance from grid text and dictionary lookups alone, and notices that Claude deliberates at length over the first corner and only briefly over the last.

The allowance is a task budget (beta, Messages API, header `task-budgets-2026-03-13`), set in `output_config.task_budget`. Its count includes thinking tokens along with tool calls, tool results and output. With adaptive thinking, where Claude determines when and how much to think, the reasoning of Claude Opus 5.6 scales down as the budget depletes.

If the final corner needs fuller reasoning, the budget needs room for it. Measuring sample puzzles without `task_budget` captures that need, because `usage.output_tokens` includes thinking as well as text and tool calls. Tool-result tokens are added to that sum before choosing a new `task_budget.total`.